**Q: If a service holds both `compliance_review_cases` scopes, does it see our prompts and Claude's replies?**

Not through those scopes. In the beta Safety Cases API on Claude Platform, they divide the work this way:

- `read:compliance_review_cases` is for listing and reading Safety Cases and Safety Notices.
- `write:compliance_review_cases` is for responding to a Safety Case.

Neither a Safety Case nor a Safety Notice ever holds a message's prompt or response, so reading those records doesn't show the conversation text. Reading a flagged message is a separate step, for which the caller gets an access token.

A Console Admin API key receives both scopes automatically if it's created while the API is available to the organization. Separately, in some organizations, keys with `read:org_audit` or `read:compliance_user_data` can also read flagged messages.